At startup, a language tutoring app rejects any model name missing from its allowlist. The developer is adding a dictionary lookup function and needs the list to reflect the models that support it.

The Claude Messages API tool loop with thinking, where Claude calls a tool and gets the result in a follow-up request, lists these supported models:

- Opus: `claude-opus-5-6`, `claude-opus-5-5`, `claude-opus-5`, `claude-opus-4-8`, `claude-opus-4-7`, `claude-opus-4-6`, `claude-opus-4-5-20251101`
- Sonnet: `claude-sonnet-5-6`, `claude-sonnet-5-5`, `claude-sonnet-5`, `claude-sonnet-4-6`
- Haiku: `claude-haiku-5-5`, `claude-haiku-4-5-20251001`
- Fable: `claude-fable-5-2`, `claude-fable-5-1`, `claude-fable-5`
- Mythos: `claude-mythos-5-2`, `claude-mythos-5-1`, `claude-mythos-5`, `claude-mythos-preview`

Two of the identifiers end in a date, `claude-opus-4-5-20251101` and `claude-haiku-4-5-20251001`, and the allowlist should copy them in full. The chosen identifier goes in the request's `model` field.